A photo-archive tagger already signs in to its other Azure services with the Azure Identity client library. It runs on App Service now and will move to Azure Kubernetes Service (AKS) next quarter. The developer dreads writing endpoint-specific HTTP code just to add Claude API calls, then rewriting it after the move.

That code is unnecessary. For Workload Identity Federation, the app can get its Microsoft Entra token from `DefaultAzureCredential` with the scope `api://<APP_ID>/.default`, where `<APP_ID>` is the client ID of the app registration that represents the Claude API audience. The library picks the correct endpoint on every Azure platform, AKS with Entra Workload Identity included.

The token then goes to the Anthropic SDK's identity token option, `identity_token_provider` in Python or `identityTokenProvider` in TypeScript, and the SDK handles the exchange and refresh.